At a craft brewery, the systems developer stores every signing key in one certificate system and dislikes copies elsewhere. To let Claude read the fermentation tracker, she plans to generate the signing authority herself and assumes that its key will never leave that system.

With an MCP tunnel in Claude Enterprise, the assumption fails under the option "your own CA". She would create the certificate authority (CA) and an Owner would add it in claude.ai, yet the CA key would still be in the deployment. There the setup component of the tunnel stack, the software she deploys, issues and renews the server certificate for the stack's proxy.

The option that matches her habit is "your own server certificate". The CA key stays in her certificate system, outside the deployment. In exchange, she issues the proxy's server certificate and takes on checking and renewing it.